A university research-computing team is building a chat bot where lab managers say yes to researchers asking for a larger Claude budget. The developer has sketched two steps: change the number, then somehow mark the ask as handled.

One call does both in the Spend Limits API for Claude Enterprise organizations. `POST /v1/organizations/spend_limit_increase_requests/{id}/approve` resolves the member's spend limit increase request and writes their per-user override, the cap set on that individual. Choose it over `POST /v1/organizations/spend_limits` whenever a request is pending, because the direct endpoint leaves the request untouched.

With the Python SDK's beta namespace and an Enterprise Admin API key holding `write:spend_limits`:

```python
client = anthropic.Anthropic()

increase_request = client.beta.organization.spend_limits.increase_requests.approve(
    "slir_01AbCdEfGhIjKlMnOpQrSt", amount="75000", suppress_notification=True
)

print(f"status: {increase_request.status}")
```

`amount` is the new cap as a decimal string in minor units, such as cents. Pass `suppress_notification` when the bot tells the requester itself.